**An HTTP 400 while fetching file metadata**

An HTTP 400 response to a file metadata request on the Claude API may carry one of four named codes: `organization_on_hold`, `cmek_key_network_blocked`, `cmek_key_disabled` or `claude_code_key_creator_not_member`. Since they share one status, the status alone does not tell them apart. They are the specific errors listed for Get File Metadata, the beta endpoint at `GET /v1/files/{file_id}`. Error handling should also allow for the API's general HTTP errors, which any method can return.